Every week Dana, a paralegal at a manufacturing firm, sorts confidentiality agreements into three piles with colored sticky notes: fine, needs a look, and trouble. The method works, but it lives in her head and stalls whenever she is out.

The `/review` skill in the Commercial Legal plugin for Claude Cowork does a similar sort. It reviews a vendor agreement, an NDA or a SaaS subscription against the team's playbook, the written record of the positions the team accepts. For NDAs, `/review` comes already structured to screen the document and sort it green, yellow or red, which separates standard paper from the exceptions. Dana adds the plugin, keeps the playbook in her working folder, and runs `/review` on each new agreement. The skill is a starting point that she can later customize with the firm's practices.